# Briefing: Claude Code gateway changes for administrators (2.1.261 to 2.1.267)

Claude Code, Anthropic's agentic coding tool, changed several behaviors for organizations that run it through a Claude apps gateway or control it with managed settings.

**Forced sign-in.** From 2.1.261, a machine whose managed settings pin `forceLoginMethod: "gateway"` ignores a leftover API key or claude.ai login and asks for `/login`. Bedrock, Vertex AI and Foundry sessions are unaffected by that change. Version 2.1.265 gave `forceLoginGatewayUrl` similar treatment: such a machine is a gateway session from startup and does not use a leftover claude.ai login or API key.

**Rate limits.** In 2.1.267, upstreams configured with `forward_user_identity` began passing a 429 response unchanged to a developer whose email was forwarded. The gateway no longer fails over to the next upstream in that case, so the proxy's per-user limits hold.

**Telemetry.** Since 2.1.265, gateway sessions export OpenTelemetry straight to a collector when the gateway's managed settings name one in `OTEL_EXPORTER_OTLP_ENDPOINT`. With no collector named, they continue to use the gateway's relay. Telemetry that Claude Desktop and Cowork send through a gateway also gained `user.email` and `user.groups`, which matches terminal sessions.

**Effort ceiling.** The `maxEffortLevel` setting, added in 2.1.267, caps the effort level on every provider, Bedrock, Vertex and Foundry included. It can sit at the top level or per model under `modelSettings`, and users remain free to choose a lower level.

**Diagnosing policy loads.** Version 2.1.261 added an "Organization policy" line to `/status` and `claude doctor`. It gives the reason the organization's policy could not be loaded, for example a proxy that does not pass the endpoint through.